After each access change, Rafael's team at a furniture retailer posts a line to its ops channel saying what was changed. He has been assembling that line from his own input variables and would like to build it from the server's answer instead.

When the Claude API's Remove Federation Rule Workspace endpoint disables a federation rule for a workspace, its 200 response looks like this:

```json
{
  "federation_rule_id": "federation_rule_id",
  "type": "federation_rule_workspace_deleted",
  "workspace_id": "workspace_id"
}
```

Rafael can check that `type` equals `"federation_rule_workspace_deleted"`, then read `federation_rule_id`, the tagged ID of the rule, and `workspace_id`, the tagged ID of the workspace named in the delete request. Removal is idempotent, so the call succeeds even if the rule had already been disabled there. Making it requires an `org:admin`-scoped OAuth access token, not an Admin API key.